# Decision Guide: Which Agent Skills Integration Path Fits Your Agent?

Supporting Agent Skills (directories holding a `SKILL.md` file of instructions for a model) involves the same core integration in any AI agent, whatever its architecture. Two factors shape the details: the location of the skills and the model's means of reaching their content. Settle both for your own agent and build only that path, because covering every scenario is not required.

**Where does the agent run?**

- On the user's machine: scan the user's filesystem for skill directories.
- In the cloud or in a sandbox: use a different discovery mechanism, such as an API, a remote registry or bundled assets.

**Can the model read files?**

- Yes: let it read `SKILL.md` files directly.
- No: either provide a dedicated tool for skill content, or inject the skill content into the prompt programmatically.

**Which scopes should exist?**

A scope is a level at which skills are installed. Most locally-running agents cover at least the project level and the user level, but those are not the only options. An admin might deploy skills across a whole organization, and an agent might ship with skills bundled into it. The right set follows from the agent's deployment model.

As an illustration, a development tool that runs on a laptop and gives its model file access would scan local directories and let the model open each `SKILL.md` itself. A sandboxed agent whose model cannot read files might obtain skills from a remote registry and deliver their content through a dedicated tool.